**How to point the Rust MCP client at a local stand-in for the Anthropic API**

The Rust client in the Model Context Protocol (MCP) tutorial "Build an MCP client" (docs version 2026-07-28) sends all of its model traffic through one helper, which takes the conversation history and returns the content blocks of the reply without altering them. The helper starts like this:

```rust
async fn request_model(&self, messages: &[Message]) -> Result<Vec<Value>> {
    let api_key = std::env::var("ANTHROPIC_API_KEY").context("ANTHROPIC_API_KEY is not set")?;
    let base_url =
        std::env::var("ANTHROPIC_BASE_URL").unwrap_or_else(|_| ANTHROPIC_API_BASE.to_string());

    let request = MessagesRequest {
        model: MODEL_ANTHROPIC,
        max_tokens: MAX_TOKENS,
        messages,
        tools: &self.tools,
    };
    // ...
}
```

1. Set `ANTHROPIC_BASE_URL` to the address of the stand-in. Without it, the helper uses the `ANTHROPIC_API_BASE` constant.
2. Keep `ANTHROPIC_API_KEY` set as well. It is read on each call, before the base URL, and its absence produces the error "ANTHROPIC_API_KEY is not set". Keep a real key secure.
3. Have the stand-in accept POST requests at `/v1/messages`, because the client appends that path to the base URL.
4. Expect the `tools` field in every request and not only the first. The client repeats it so that Claude can go on calling tools across turns.
5. Script the replies around the logic of `process_query`, the method that handles one user query. It loops over replies, collecting `text` blocks and gathering `tool_use` blocks, which are requests to run an MCP tool. A reply containing `tool_use` leads to tool calls and another request. A reply without one ends the loop, and the collected text is returned.